**How to get a practitioner Claude-certified**

These steps describe how a firm takes someone through Anthropic's Claude Certification Program, the set of role-based credentials for people who put Claude to work for customers.

1. **Join the Claude Partner Network.** Exams are available to members of the network, so membership comes first. Firms join at claude.com/partners, and membership is free.

2. **Register the practitioner.** The same address, claude.com/partners, is where a firm registers its people.

3. **Start at the foundation level.** Every path to a credential begins with a foundation-level certification. The professional level comes afterward.

4. **Prepare.** Anthropic Partner Academy offers a preparation course for each credential.

5. **Validate identity.** A test taker must confirm who they are before the exam begins.

6. **Take the proctored exam.** Proctored means taken under supervision. Exams are securely administered and delivered through Pearson Professional Assessments.

7. **Collect the badge.** A person who passes receives a digital badge through Credly by Pearson. Completed certifications are recognized with partner badges, which show demonstrated expertise in a specific product area.

8. **Advance.** From a foundation-level certification, the path continues to the professional level.

Three services are involved, and each has its own job. Preparation courses are found in Anthropic Partner Academy, the exam itself is delivered through Pearson Professional Assessments, and the digital badge comes through Credly by Pearson. The course prepares a candidate, but the digital badge is issued only to those who pass the supervised exam.